**Which model was selected for this chat?**

A value like `claude-opus-5` in a chat record from Anthropic's Compliance API identifies the model that was selected for that chat. Not every chat has such a value. Legacy chats for which no model was ever recorded may return null, so code that groups chats by model has to allow for it. The Get chat messages endpoint reports this at the chat level, outside the message array, in the field called `model`.